**Q: Do I have to resend the whole domain entry just to change which requests it applies to? I'm on the Claude Tag API.**

No. In the Claude Tag API, which is in beta and available to Claude Enterprise organizations only, an update to a Bundle's domain entry accepts `match`, `action`, or both. The `match` object selects the requests the entry covers, and `action` is either `{"type": "allow"}` or `{"type": "block"}`. To change only which requests are covered, send `match` by itself.

The update is a `POST` to this path:

```
POST https://api.anthropic.com/v1/organizations/claude_tag/bundles/{bundle_id}/domains/{domain_id}
```

Authenticate with an Enterprise Admin API key and include the Claude Tag API headers. The response contains the updated entry.